When a sales team needs to sign a non-disclosure agreement, a fast GREEN / YELLOW / RED triage keeps lawyers focused on the NDAs that need them. When procurement sends over a draft SaaS agreement or vendor MSA, the task is different: compare it with the team's playbook of contract positions, flag where it deviates, propose redlines and send it to the right approver. Both tasks are handled by one command in the commercial-legal plugin of Anthropic's claude-for-legal repository, `/commercial-legal:review`.